**`claude rm` and worktrees still in use (Claude Code v2.1.227)**

`claude rm` deletes a Claude Code background session, and agent view (`claude agents`, research preview) offers deletion too. Starting with v2.1.227, a delete kept both the session and its git worktree while another live Claude Code session was running inside that worktree directory. In that case `claude rm` printed `kept <id>` with the reason, which named the other session's process ID, and agent view showed `not deleted` on the row with the reason in the footer. Earlier releases removed the worktree while the other session was still working in it.